**Request bodies when `ant` receives its credential through a pipe**

Standard input can't carry both a credential and a request body in the same `ant` command. When a secret manager pipes in a Claude API key or token, the CLI reads the whole stream for that credential, and the body has to be given with flags. A pipeline that lists models looks like this:

```bash
op read op://vault/anthropic/api-key | ant --api-key-stdin models list
```

The two options that behave this way in `ant` 2.0.0 are `--auth-token-stdin`, for a token, and `--api-key-stdin`, for a key.